# Decision guide: loading a Claude Code plugin while you develop it

During development it helps to have Claude Code read the files you are editing. Several ways of loading a plugin do that, because they load it in place and don't copy it into the plugin cache.

**Choose `--plugin-dir` with a directory** to load the plugin straight from its folder on your machine. Skills-directory plugins, kept under `~/.claude/skills/` or `.claude/skills/`, load in place the same way.

**Choose an archive when you have a packaged build.** A `.zip` passed to `--plugin-dir`, or an archive from `--plugin-url`, is extracted into a session temp directory before it loads.

**Choose a local marketplace to work with the marketplace entry as well.** Add the marketplace from a local path and list the plugin by a relative path. Claude Code loads it from its path inside the marketplace folder. After an edit, start a new session or run:

```text
/reload-plugins
```

The change applies with no version bump. Hook processes, MCP servers, and LSP servers belonging to the plugin see `CLAUDE_PLUGIN_ROOT` pointing at your source directory.

The local marketplace option leaves one job to you. Claude Code doesn't install Node.js dependencies into the source directory of such a plugin. Either install them there yourself, or have a hook install them into `${CLAUDE_PLUGIN_DATA}`, the plugin's persistent directory.

Whichever option you pick, developing on Windows can hide a portability problem. Component paths written with backslashes load on Windows only, because Claude Code on macOS and Linux rejects a path containing a backslash anywhere, even one that stays inside the plugin. Use forward slashes, as in `./commands/deploy.md`.